**`rbac_group_order_limit_exceeded` when adding Claude Code settings for another group**

We've been rolling out per-group Claude Code managed settings, and the latest write failed with a 400 and this code. Is my JSON too big?

**Answer:** The size of your document isn't the cause. On `POST /v1/organizations/claude_code/managed_settings/rbac_groups/{rbac_group_id}`, HTTP 400 with `rbac_group_order_limit_exceeded` in `error.details.error_code` means the RBAC Group order, `rbac_group_order`, already contains as many groups as it is allowed to. New settings join that order, and it has no room left. Delete the settings of some other group first, then send your write again. The endpoint belongs to the Claude Code Managed Settings API, in beta for Claude Enterprise organizations only.